**I'm new to hooks. Is there a way for one to give Claude Code another folder to work in when it approves a request?**

There is. Claude Code calls these folders working directories, and a `PermissionRequest` hook can change the list through a permission update entry in the `updatedPermissions` array of an `"allow"` decision. Use the type `addDirectories` to add folders and `removeDirectories` to take them away. Each of the two types has a `directories` field, which holds an array of path strings, and a `destination` field, which says where the change is saved.

```json
{
  "type": "addDirectories",
  "directories": ["/path/to/shared-lib"],
  "destination": "session"
}
```

The `session` destination shown here writes to no settings file.